The Margin Formulas block of the 3-statement-model skill's formula reference, in Anthropic's anthropics/financial-services repository, uses Net Revenue as the denominator for all four margins. It also gives two routes to EBITDA (earnings before interest, taxes, depreciation and amortization): add depreciation and amortization (D&A) to EBIT, or subtract operating expenses (OpEx) from Gross Profit.

```
Gross Margin %      = Gross Profit / Net Revenue
EBITDA              = EBIT + D&A  (or = Gross Profit - OpEx)
EBITDA Margin %     = EBITDA / Net Revenue
EBIT Margin %       = EBIT / Net Revenue
Net Income Margin % = Net Income / Net Revenue
```